Tomasz works on a Windows laptop, installed Claude Desktop from the Microsoft Store, and signs in with his Claude account. His colleague on a Mac reaches the staging server from Desktop through a jump host, and he wonders whether her `ProxyJump` entry will behave identically for him.

Both want an SSH session, which runs Claude Code on a remote machine while the person works in Desktop. Normally Desktop connects by running the computer's own `ssh` program. On Windows with a Claude account sign-in, however, it can use its built-in SSH client instead, and a Microsoft Store install is one example of when that happens. To use setups such as `ProxyJump`, Kerberos, and SSH certificates (`CertificateFile`), Tomasz needs to connect through Microsoft's OpenSSH client.